**Q: I'm new to embedding Zoom and went with Component View. Can my app find out up front if the user's browser handles camera, mic and screen sharing?**

A: It can. In a Zoom Meeting SDK for Web app that uses Component View, call `client.checkSystemRequirements()` and look at three fields on the result: `requirements.video`, `requirements.audio` and `requirements.screen`. They tell you whether video, audio and screen share are supported. The browser-support reference in the Zoom plugin for Claude (anthropics/knowledge-work-plugins) gives this example:

```javascript
// Component View
const requirements = client.checkSystemRequirements();
console.log('Video supported:', requirements.video);
console.log('Audio supported:', requirements.audio);
console.log('Screen share supported:', requirements.screen);
```

Apps built on Client View call `ZoomMtg.checkSystemRequirements()` instead.